Shortened session length is the setting that overrides the default lifetime of a Claude session in Enterprise organizations and Console accounts. By default, a session remains active as long as the user stays active. Enabling the setting replaces that behavior with a maximum length, after which the user has to sign in again regardless of activity. Disabling it returns new sessions to the default.